**Q: Pre-upgrade audit turned up three suspicious things in our Claude wrapper: `parse(stream=True)`, a `compaction_control` argument, and `isinstance(x, Stream)`. Which of them survive `anthropic` 1.x?**

None of the three carries over unchanged to the `anthropic` Python SDK 1.x, and each has its own fix:

- **`parse(stream=...)`**: switch the call to `messages.stream()`, which takes its place for streaming.
- **`compaction_control`**: remove it and use server-side compaction instead.
- **`isinstance` checks on `Stream`**: these break and have to be retargeted, so review each branch that depends on one.

All three are breaking changes from 0.x. When the edits are done, search again for the old names, run `python -m compileall -q` over the code you changed, and run your type checker if the project has one configured.